# Practice problems: Claude API headers over raw HTTP

Each problem describes a request built by hand with cURL. Answers follow.

## Problems

1. A request to `https://api.anthropic.com/v1/messages` uses a beta feature. It sends `Content-Type`, `x-api-key` and `anthropic-version`. What is missing?
2. A developer has a beta feature ID and puts it in `anthropic-version`, in place of the date. What is wrong?
3. A request uses no beta feature. Which of `anthropic-version` and `anthropic-beta` can it drop?
4. One program holds an API key scoped to the whole organization. It makes a Messages call and then an Admin API call. Which of the two carries `anthropic-workspace-id`?
5. The Messages call in problem 4 starts using a beta feature. How many headers does it now need?

## Answers

1. The `anthropic-beta` header. A beta feature is used by naming its beta ID there, on top of the three headers already present.
2. The headers have been given each other's work. `anthropic-version` holds the API version, `2026-10-21`, and is required. The beta ID belongs in `anthropic-beta`, so the request needs both lines.
3. Only `anthropic-beta`. It is required for beta features alone, while `anthropic-version: 2026-10-21` has to stay.
4. The Messages call. With an organization-scoped key the client sends `anthropic-workspace-id: wrkspc_...`, where the value is a workspace ID. The Admin API refuses the header, so the second call must omit it.
5. Five: `Content-Type: application/json`, `x-api-key` with the API key, `anthropic-version: 2026-10-21`, `anthropic-beta` with the feature's ID, and `anthropic-workspace-id` with the `wrkspc_` ID.